At a biotech company, a computational biologist is planning analyses for three incoming datasets. One measures RNA and protein, one measures only how accessible the chromatin is, and one measures RNA alongside accessibility. She needs a model for each. The model selection guide in the scvi-tools skill of Anthropic's Bio-Research plugin matches models to data types.

CITE-seq data, meaning RNA plus protein, goes to totalVI for multi-modal integration and protein denoising. Data from scATAC-seq, the single-cell accessibility assay, goes to PeakVI for chromatin accessibility analysis. Multiome data, meaning RNA plus ATAC, goes to MultiVI for joint modality analysis. The choice follows from what was measured, so accessibility alone points to PeakVI, while accessibility paired with RNA points to MultiVI. Detailed steps are in `references/citeseq_totalvi.md`, `references/atac_peakvi.md` and `references/multiome_multivi.md`.